The technical co-founder of a landscaping-quote app would rather click than script, and she wants to know where to connect the company's storage and whether she can finish alone.

For Enterprise Frontier Safeguards (EFS) offered to customers on Claude Platform, the Claude Console route begins on the Data retention page, at platform.claude.com/data-controls/retention. She selects **Organization** at the top of the page, finds **Storage destinations**, and follows **Connect storage**.

This is a job to do with the company's cloud team, because part of setting up customer-owned storage happens inside the company's cloud account. Switching to the Admin API wouldn't remove that work, since both routes include the cloud-account part. If the company uses a customer-managed key, which is optional, it also creates and registers that key.